To find out whether branded PowerPoint templates are already available as skills, Claude is instructed to filter the skills directory for two name patterns before any slide is built:

```bash
ls skills/ | grep -E "ppt-template|brand-guidelines"
```

Matches are presented to the user, who picks one or opts for a clean professional format. A chosen template is loaded through `skill: "[template-name]"`. This check belongs to the `/one-pager` command, which makes one-page company profiles in the Investment Banking plugin of Anthropic's anthropics/financial-services repository.